The privilege-log-review skill in Anthropic's claude-for-legal litigation-legal plugin gives a warning before service or designation when the user's role is Non-lawyer. It says over-designation risks sanctions and loss of credibility, under-designation risks waiver, and a misdesignated production may be unrecallable, then asks whether an attorney has reviewed the work. If not, it generates a one-page brief for the attorney covering the matter, entry counts, flags and close calls, patterns, waiver-doctrine posture by privilege type, what could go wrong and what to ask. It also points to the professional regulator's referral service.